**Q: I sent a contract out through Lumin from Claude last week and I've lost track of it. Can Claude chase it up for me, and what do I get once everyone has signed?**

Yes. With the Lumin plugin connected, Claude can check who has signed a signature request and who hasn't, so you can see which people are holding it up. It can then send reminders to signers. After signing, Claude can download the signed copies together with their Certificate of Completion. A typical sequence in chat would be to ask who is still outstanding on the contract, ask Claude to send a reminder, and later ask for the signed copy.